**Where do skills, memory stores and vaults go in an `ant apply` repo?**

*My agents already sync with `ant apply`. Now I'm adding a skill, a memory store and a vault. I assume the vault file is where I list the tokens?*

It isn't. A vault file such as `vaults/team.yaml` holds only `display_name`, plus metadata. It defines the container and never a credential.

The other two Managed Agents resources have their own shapes. A skill is a directory with `SKILL.md` at its root, and a memory store is a YAML file:

```
skills/pr-summary/SKILL.md
memory_stores/notes.yaml
vaults/team.yaml
```

Anthropic's `ant` CLI needs to be 2.18.0 or later for `ant apply`. Credentials have a separate command, `ant beta:vaults:credentials create`.